**`inferenceBedrockBearerToken`**

`inferenceBedrockBearerToken` is the Claude Desktop on 3P configuration key that holds an Amazon Bedrock bearer token. The token is a long-lived secret that IT distributes in the managed profile, and devices need nothing installed beforehand. It is the simplest way to start, which suits a proof of concept or a single team. Because the key is shared, CloudTrail shows no per-user identity, and the approach is not recommended for broad rollout.